**Our admin allowed our internal git host for Claude Code plugin marketplaces. I added the repo as `owner/repo` and it's still blocked by enterprise policy, with a tip about GitHub. Doesn't the short form use whichever host is allowed?**

No, the `owner/repo` shorthand points at github.com. When the managed `strictKnownMarketplaces` allowlist permits a git host by hostname and you pass the shorthand, Claude Code treats the source as a github.com repository, refuses it, and adds a `Tip:` saying that the shorthand assumes github.com.

If the repository lives on your internal host, add the marketplace again with its full URL, so the hostname is part of the source. At the Claude Code prompt, that looks like this:

```text
/plugin marketplace add git@git.example.com:owner/repo.git
```

Replace the host, owner and repository with your own values.